Three failures and two successes are the correct outcome when a Claude Managed Agents session is confined by NVIDIA OpenShell under the anthropics/claude-quickstarts policy. Writing to `/etc` should give `Permission denied`. Running `curl https://example.com` should give `curl: (7) Failed to connect`. Requesting `https://api.anthropic.com/v1/models` with `curl` should return a 403 body containing `"error":"policy_denied"`, since the policy permits that host but not that route. Only the writes to `/workspace` and `/tmp` go through. These five commands make up the OpenShell quickstart's first test session.